Docker Compose runs the Claude Enterprise MCP tunnel stack on a Linux host or VM; for Kubernetes, the tunnel is set up with Helm instead. The Compose route requires Docker Compose 2.24 or later, a user with access to Docker and `sudo`, cosign 3 or later, and OpenSSL 3. The engineer doing the deployment runs the commands in bash or zsh.